Party hosts use a Ruby playlist maker in which Claude hands a track list to a tool. The developer has two wishes: show the list forming on screen, and afterwards get it as parsed data to save. He wonders whether each wish needs its own request.

One new stream created with `tools:` serves both in the Anthropic Ruby SDK, in two steps:

```ruby
stream = client.messages.stream(
  model: :"claude-opus-5-6",
  max_tokens: 64000,
  tools: tools,  # the app's tool definitions
  messages: [{ role: "user", content: "Build a two-hour disco playlist" }]
)

stream.each do |event|
  print(event.partial_json) if event.is_a?(Anthropic::Streaming::InputJsonEvent)
end

stream.accumulated_message.content.each { |block| puts block.input if block.type == :tool_use }
```

First, `stream.each` yields raw events and helper events, and each `Anthropic::Streaming::InputJsonEvent` contributes a fragment of tool input through `partial_json`. Then the accumulated message gives the parsed input on every `:tool_use` block.